While updating tool declarations for a move from Claude Opus 4.1 to Claude Opus 5.6, look for an older code execution entry. A project whose requests declare `code_execution_20250522` has an upgrade worth weighing during the same round of edits, although it is recommended for consideration and not stated as mandatory. The version to upgrade to is `code_execution_20260521`.